A tool for cleaning up employee handbooks sends a long document to Claude Sonnet 5. The prompt shows how the opening section should be restyled, with a bold heading and short bullets. The result has a tidy first section, followed by nine more in their original form.

Claude Sonnet 5 did what the wording covered. It interprets prompts literally, particularly at lower effort levels, and it does not silently carry an instruction from one item over to another. A developer who wants an instruction applied broadly has to state its scope. One added sentence handles the handbook case:

```text
Apply this formatting to every section, not just the first one
```

The same approach works for any repeated unit. If a rule should cover all chapters, rows or files, the prompt for Claude Sonnet 5 should say so outright.